**Help desk reply: "Our admin key stopped reading the Activity Feed"**

Hi Dana,

You wrote that your Claude Console organization, which is linked to a Claude Enterprise parent organization, accepted the Enterprise Frontier Safeguards terms, and that your existing key gets "Key not restricted to the organization" from the Compliance API.

Start with the prefix. Yours begins with `sk-ant-admin01-`, which marks a Console Admin API key, and such a key's scopes are set by when it was created. One made before the terms were accepted can fail with your error or with "Insufficient scope: Activity Feed".

You also mentioned looking for a scopes list. The **Scopes** column lives under **Keys** on the claude.ai API settings page (`claude.ai/admin-settings/api-access`) and applies to Compliance Access Keys. Those are `sk-ant-api01-` Enterprise Admin API keys holding only Compliance API scopes, chosen at creation. Console Admin API keys have no selectable scopes, so for yours the useful signals are the prefix and the text of a 403 `Missing required scopes` error.

The fix is a new Console Admin API key. Here is what to expect from it:

- It reads your organization's activity and is restricted to that organization, so other organizations under the parent stay out of reach.
- Calling the Admin API's Get Compliance Settings endpoint with it should show `state.type` as `enabled`.
- It also receives the Safety Cases scopes if the Safety Cases API is available at the moment you create it.

Any pagination cursors your integration has saved remain usable after a key change, because a cursor is scoped to the organization and not to the key.